**First week with the Claude API, and I keep seeing "beta header" mentioned. What is that for?**

A beta header gives your request access to experimental features and new model capabilities before they become part of the standard API on Claude Platform. When a feature lists a required beta header, you include that value with the requests that use the feature.

Context editing is an example. It selectively clears content such as old tool results or earlier thinking blocks as a conversation grows, and it is in beta on every model. To use it, you send `context-management-2025-06-27` as the beta header on a Messages API request (`/v1/messages`) that includes `context_management`.